**Q: A teammate pulled my branch and can't see the eval report I was viewing. How do they get `report.html` back?**

They regenerate it, since the recommended commit from `/claude-api build-eval` gitignores `report.html`. The lite report builder ships with the claude-api skill, not with your repo. Running any `/claude-api` command extracts it at `shared/evals/report/build-report-lite.mjs` along with the guides. Your teammate then runs the builder with `node` on the eval directory:

```bash
R="<base directory>/shared/evals/report"
B="$R/build-report.mjs"; [ -f "$B" ] || B="$R/build-report-lite.mjs"
node "$B" .claude/hillclimb/<flow>/
```

`<base directory>` is the "Base directory for this skill" shown when the skill loaded, and `<flow>` is the evaluated flow. The snippet uses the full viewer's `build-report.mjs` when present and falls back to the lite builder.